A board director at a target company hears a bid quoted as a figure per share and asks what the buyer is paying for the whole business once borrowings are counted, and how that price compares with earnings.

Step 2 of the merger-model skill, found in the investment-banking plugin of Anthropic's anthropics/financial-services repository, is a purchase price analysis that lays this out in one table. It starts with the offer price per share and the premium to current, meaning how far the offer exceeds today's share price. These lead to equity value. The next row, "Plus: net debt assumed", is added to arrive at enterprise value (EV). The table ends with two multiples implied by the offer: EV / EBITDA and P/E. The director would read the enterprise value row for the first question and the two implied multiples for the second.